# Code review: plugin marketplace entries for Claude Desktop on 3P

A colleague submitted this draft `allowedPluginMarketplaces` entry, which points Claude Desktop on 3P at a plugin catalog. It has errors.

```json
{
  "url": "https://it-bot@git.acme.example.com/it/tools.git",
  "ref": "a1b2c3d",
  "credentialKind": "credentialHelper"
}
```

**Missing `source`.** The field is required. This repository isn't on GitHub, so the value is `"git"`. The other choices are `"github"`, paired with `repo` as `owner/name`, and `"url"` for HTTPS hosting.

**`it-bot@` in the URL.** The `url` field must not contain a `user@` before the host name, credentials, or a query string.

**Short SHA.** `ref` accepts a branch, a tag, or a full 40-character commit SHA.

**No `path`.** In this repository, `.claude-plugin` sits in the `claude` subdirectory. `path` names that subdirectory whenever it isn't the root.

**No helper path.** When `credentialKind` is `"credentialHelper"`, the `credentialHelper` field is required. It is invalid with other kinds, such as `"userGit"` or `"inferenceCredential"`.

**Suggestion: add `expectedName`.** Claude Desktop then rejects the fetch unless the `name` in `marketplace.json` is an exact match, which stops a renamed marketplace from silently replacing another.

```json
{
  "source": "git",
  "url": "https://git.acme.example.com/it/tools.git",
  "ref": "a1b2c3d4e5f6a7b8c9d0e1f2a3b4c5d6e7f8a9b0",
  "path": "claude",
  "expectedName": "acme-internal",
  "credentialKind": "credentialHelper",
  "credentialHelper": "<path of your helper>"
}
```

The author also asked whether `manifestSha256` belongs here. It doesn't, because that field is for `url` sources. It holds the hex SHA-256 of `marketplace.json`, and Claude Desktop refuses a file whose digest differs.